The Orion plugin for Claude respects the user's existing Orion and Redtail permissions, according to Orion's listing in the Claude marketplace. The plugin connects Claude to Orion Connect, Orion's portfolio accounting solution, and Redtail, Orion's CRM. The listing's wording on this point is a single sentence: "The plugin respects your existing Orion and Redtail permissions."